**Leading a report with its most important sentence**

Directly under a heading of report name and period, the owner reads one sentence stating the most important thing the report says. Bolded metrics come next, each with its value and its change against a comparison, as in this sample line:

```
**Sales** — USD 43,200, up 2% vs. same week last year
```

Findings then appear under "What stands out", anything needing a decision goes under "Worth a look" with a suggested next step, and a last line lists the tabs of the attached workbook. This is the chat summary layout that the report-builder skill, in Anthropic's small-business plugin, prescribes for Claude.